A `400` from the Claude Enterprise Plugins API is not always caused by bad input. For an organization that uses a customer-managed encryption key, a version's files are encrypted with that key, so losing access to it blocks downloading archives, creating plugins or versions, and changing the served version. Installation settings keep working normally, and the failures end when the key is restored. In `error.details.error_code`, an unavailable key shows up as `cmek_key_disabled` or `cmek_key_network_blocked`.